**Q: Claude in Chrome reached a sign-in page and a form appeared in my desktop app asking for my password. What is that?**

That is the secure sign-in form. When a Claude in Chrome task needs a login, Claude can show this form in Claude Desktop, on the computer where Chrome is open. First confirm that the form names the site you expect. Then enter your password or one-time code, and the browser fills it in for you. Support for PINs and API keys is rolling out gradually.

The form works in chats and Claude Cowork tasks while Claude Desktop is open on macOS or Windows. Some organizations can't use it, including those that have enabled HIPAA. It also isn't available on every site.